**What order do the parts of a fourth-grade reading lesson come in when Anthropic's K-12 lesson-planning skill builds one?**

Grade 4 falls in the grades 3–5 band, which the `k12-lesson-plan-creation` skill calls "Transitional Comprehension." The skill's English language arts (ELA) reference file, `references/ela.md` in Anthropic's `anthropics/k12-teacher-skills` repository, gives that band a typical arc of six phases: Launch → Close Reading → Discussion → Vocabulary → Writing Task → Exit Ticket. Students meet the text, read it closely, talk about it, study target words, write from evidence and finish with one check question. The sequence is described as typical, and the skill is told to scale it to whatever the teacher requested.